Whenever a long web lookup stops early, a board-game rules helper written in Python appends a user message saying "please keep going." Its author wonders whether an empty tool answer would be cleaner.

Neither belongs in the request. A Claude API response with `stop_reason` equal to `"pause_turn"` means the API paused its server-side tool loop, and the continuation needs only the original user message plus the paused content as an `assistant` message:

```python
original_user_message = {"role": "user", "content": "Find official errata for this game's trading rules"}
tools = [{"type": "web_search_20250305", "name": "web_search", "max_uses": 10}]

if response.stop_reason == "pause_turn":
    continuation = client.messages.create(
        model="claude-opus-5-6",
        max_tokens=4096,
        messages=[original_user_message, {"role": "assistant", "content": response.content}],
        tools=tools,
    )
```

The model, `max_tokens` and `tools` match the first call. No `tool_result` and no new user message are added. The continuation can pause again, so its `stop_reason` needs checking as well.